# Pairing session: why the second deploy result was rejected

Priya and Tomás were debugging a `deploy_service` custom tool in a Claude Messages API conversation that uses async tools, the feature that lets one tool call receive several results over time.

**Tomás:** The deploy finishes, I send the outcome, and I get a 400: ``unexpected `tool_use_id` found in `tool_result` blocks``.

**Priya:** Look through `messages` for a `tool_use` block whose `id` is the same as your result's `tool_use_id`. Is there one?

**Tomás:** Yes. This was my first answer to it:

```json
{
  "type": "tool_result",
  "tool_use_id": "toolu_deploy1",
  "content": [{"type": "text", "text": "Deploy started, check back soon."}]
}
```

**Priya:** That block has no `status`, so it's a final result. The words "deploy started" change nothing. The call was never async, and you're now giving it a second result. Drop the late one.

**Tomás:** And for the next deploy?

**Priya:** Make the first answer a running result by adding `"status": "running"`, and have the wait tool in `tools`. Only a call that starts that way accepts later results.

**Tomás:** Could I then send `completed`, and a health-check note after it?

**Priya:** No. The final result closes the call. A result that follows running and then final fails with `was sent after the call ended`, and you have to drop it.

**Tomás:** So today's deploy outcome is simply gone from the conversation?

**Priya:** Claude doesn't receive anything you drop. If it still needs the outcome, return it from a later tool call. A tool that reports the deploy's status would do.